**Surely the platform locks a file while one call is writing it?**

*I run Claude Managed Agents with async tools in a self-hosted sandbox, and two scripts update the same lockfile.*

Don't assume that. With async tools (beta, header `managed-agents-2026-04-01`), calls can run at the same time even when they change the same files, so those two updates can collide. The opposite assumption is unsafe too: the API doesn't guarantee that any two calls overlap, so a design that needs both calls to be running together isn't backed by any promise.

In a self-hosted sandbox specifically, several `bash` calls can be open at the same time. The worker determines which shell runs each one, so check your worker's behavior to learn whether those calls share a shell.